Connecting Claude to PubMed, bioRxiv, ChEMBL, Clinical Trials, and other research databases is part of what the **Claude Science: Life sciences** set of plugins provides. A researcher working on genetics, proteins, drug research, or another life sciences field picks this set when choosing what to add in Claude Science setup. That researcher also needs **Claude Science: Research and analysis**, the set for any field of research, because Life sciences depends on it.